**Where does alert priority live if I'm converting Claude Compliance API Security posture activities to OCSF? I can't find a severity lookup table.**

There is no lookup table, because severity never varies. In the mapping to the Open Cybersecurity Schema Framework (OCSF) 1.6.0, `severity_id` is `1` (Informational) on every event, whatever the Security posture activity reports. An attestation that was `attested` and one that was `cleared` both receive this value:

```json
{ "severity_id": 1 }
```

Priority is decided later. When you want a change to raise an alert, write a detection rule for it and set the alert's priority in that rule. The stored OCSF event stays Informational.